`build-mcp-server` is the entry-point skill of Anthropic's `mcp-server-dev` plugin for building MCP servers. It interrogates the use case, chooses a deployment model, chooses a tool-design pattern, and routes to a specialized skill. The deployment models it chooses among are remote HTTP, MCPB (a bundle of a local stdio server and its runtime) and local stdio.